**Code of Conduct violations: MCP escalation path**

A Code of Conduct violation in the Model Context Protocol (MCP) project is escalated first to a Community Moderator, the role that enforces the Code of Conduct and handles incidents. The second escalation is a Core Maintainer, a member of the project-wide technical leadership. The response time is immediate, unlike technical disagreements, which have 5 business days.